**Q: I assumed the text of a Claude Code slash command should describe to my teammates what's about to happen, like help text. Is that how to write it?**

No. The command-development skill in the plugin-dev plugin (anthropics/claude-plugins-official) marks this point as important: its example commands are "written as instructions FOR Claude (agent consumption), not messages TO users." The reader of the command body is Claude, and the skill puts the rule this way: "Commands tell Claude what to do, not tell users what will happen."

The skill's examples show the style. The `/review` command opens with "Review the code in this repository for:" and closes with "Provide specific feedback with file and line references." Both lines are directions addressed to Claude, written as imperatives.